**Why does adding a workspace ARN to `CreateWorkspace` do nothing? This is Claude Platform on AWS, and I'm used to putting an ARN on every statement.**

`CreateWorkspace` works at the account level, and so does `ListWorkspaces`. Neither operation is tied to one workspace, so a workspace ARN in the `Resource` field has no effect on them. Claude Platform on AWS controls access through AWS IAM, with actions under the `aws-external-anthropic` prefix, and these two need the wildcard resource:

```json
{
  "Effect": "Allow",
  "Action": [
    "aws-external-anthropic:CreateWorkspace",
    "aws-external-anthropic:ListWorkspaces"
  ],
  "Resource": "*"
}
```

If your other permissions are pinned to a workspace ARN, leave that statement as it is and put the account-scoped actions in a separate one like this.